Which fund is most likely to issue a client's next capital call? The indicator used is the fund holding the largest share of the unfunded commitment still outstanding, and Claude is instructed to point it out. It emerges from position-level cash-flow data that also lists contributions, distributions, subscriptions and redemptions. The instruction appears in `/alts-brief`, a skill for reviewing a household's alternative investments in Anthropic's Claude for Financial Advisors plugin.